The owner of a bicycle repair shop has a Python script that drafts customer replies with Claude. She wants Claude to consult saved notes about past repairs, and she expects to need a separate endpoint or client.

With the memory tool, she keeps the ordinary Messages call. The tool gives Claude a `/memories` directory of files that persists across conversations, and switching it on means passing one `tools` entry to `client.messages.create`:

```python
import anthropic

client = anthropic.Anthropic()

message = client.messages.create(
    model="claude-opus-5-6",
    max_tokens=2048,
    messages=[
        {"role": "user", "content": "Draft a reply about the blue road bike's repair."}
    ],
    tools=[{"type": "memory_20250818", "name": "memory"}],
)

print(message)
```

The request targets `claude-opus-5-6` with a 2048-token limit. Her script still has to execute the memory operations that the reply asks for, because the tool runs client-side, and her handler must reject paths outside `/memories`.